**Where the notes from a project's tasks are saved**

When a task or scheduled task inside a project saves or revises a note in Claude Desktop on third-party (3P), the change goes to that project's own memory. The files under `local-agent-mode-sessions/.../memory/memory/` stay as they were. An administrator looking for the project's notes on disk finds them in a directory identified by the project's ID: `local-agent-mode-sessions/.../spaces/<projectId>/memory/`.